**Worked example: from eight expense reports to three budget checks**

The Claude Cookbook's Programmatic Tool Calling (PTC) example, dated November 24, 2025, ran `claude-sonnet-4-6` on the Claude API against a mock expense service. PTC means that Claude writes code which calls tools inside the code execution environment.

**Step 1: gather and reduce.** Claude's code called `get_expenses` for Q3 once per engineer, eight times in total. The detailed expense records were handled by the script and never entered the model's context. What came back was this printout:

```
Found 8 engineering team members

Employees who exceeded $5,000 standard budget: 3
ENG001: Alice Chen - $9177.88
ENG003: Carol White - $6483.49
ENG007: Grace Taylor - $5289.35
```

**Step 2: write the follow-up.** Having read the printout, Claude produced another script to see whether those three employees had custom budget exceptions. Inside `async def main()`, it issued the lookups in parallel using asyncio:

```python
exceeded_ids = ['ENG001', 'ENG003', 'ENG007']
budget_tasks = [
    get_custom_budget({'user_id': emp_id})
    for emp_id in exceeded_ids
]
budget_results = await asyncio.gather(*budget_tasks)
```

**Step 3: look at the response that carried it.** The printout and the new script arrived in the same API response, since a PTC response can combine block types. It opened with a Code Execution Result block containing the printout, continued with a Text block in which Claude stated its next move, and then held a Server Tool Use block with the second script. Tool Use blocks for the `get_custom_budget` calls made by that script came after it. The response's stop reason was `tool_use`.